**User stories for the customer-facing side of a Claude support agent**

Customers never see the Claude API or the server code behind a support agent. They meet the agent through a web interface, which should be a user-friendly web UI. The three stories below describe that interface for an agent whose answers are streamed, meaning delivered in pieces while Claude is still writing.

**Story 1. As a customer, I want to watch the answer appear.**

- The back end requests responses through the Anthropic Streaming API.
- The front end is set up to handle chunks, which are the partial pieces of text that make up a streamed response.
- Every chunk goes on screen when it is received, so the reply looks like someone typing in real time.

**Story 2. As a customer, I want a long answer to be there when I come back to the page.**

- The application has a mechanism that saves the full response, in addition to displaying the chunks.
- A customer who navigates away and returns can view that saved response.

**Story 3. As a customer, I want to pick up the conversation where I stopped.**

- The service that the web UI talks to retains context across the customer's departure and return.
- A follow-up such as "and what would that cost per month?" continues the same conversation.

Stories 2 and 3 start from the same event but cover different things. Saving the full response lets the customer read an answer again. Context retention gives the conversation itself continuity, so the next message builds on what came before.